A two-person mobile game studio loses an hour each time a build fails: Mei opens the log, scrolls for the cause and posts a note on the pull request. She wants help with it but isn't ready to let an agent change any code.

That caution matches the recommended first step for bringing Claude Code into a CI/CD pipeline, which is read-only judgment work through `claude -p`, Claude Code's non-interactive mode. Triaging a failed build, summarizing a flaky test and drafting the changelog all qualify. Mei adds a step that runs only when the build fails:

```yaml
- name: Triage failed build
  if: failure()
  run: >
    claude -p "Read the build log at out/build.log. Identify the most
    likely cause, say whether the failure looks flaky or real, and write a
    three-line summary for the PR thread." >> triage.md
```

The summary lands in `triage.md`, ready for the PR thread.